**People keep telling me my prompts for Claude should be "clear". I'm new to this and that advice feels a bit empty. What would I actually do differently?**

The Claude Academy course "Claude with Amazon Bedrock" breaks "clear" into three concrete habits:

- Use simple language that anyone can understand.
- State exactly what you want without beating around the bush.
- Lead with a straightforward statement of Claude's task.

You can check a draft against each one. Would any reader follow the wording? Does it name the thing you want outright? Is the task the first thing on the page? "Write three paragraphs about how solar panels work." passes all three checks.